An EFS customer-owned storage setup on AWS (Enterprise Frontier Safeguards, in beta) has three parts: a bucket, a KMS key, and IAM roles. A single CloudFormation or Terraform file builds the whole set, whereas your own tooling requires creating each part yourself. One AWS account may hold multiple buckets, including buckets of different Anthropic organizations. In that arrangement every organization needs its own bucket and KMS key, and every bucket needs its own stack or, under Terraform, its own folder.